Wondr Health's clinical team had to trust an AI coach before it could be put in front of participants in the company's weight management program. The project team credited that confidence to bringing the clinicians into the tool early, "as a partner in evaluation, not a gate at the end." The tool was the testing console built for Wonda, the Claude-powered coach developed with Blank Metal, and it let clinical and coaching staff test Wonda's responses themselves with no engineering support.